`SDKPartialAssistantMessage` is the streaming partial message type in the TypeScript Agent SDK (`@anthropic-ai/claude-agent-sdk`). Its `type` is the string `"stream_event"`, and its `event` field holds a `BetaRawMessageStreamEvent`, a type that comes from the Anthropic SDK. The SDK emits these messages only when the `includePartialMessages` option is true, so an application that leaves the option off does not receive them.

```typescript
type SDKPartialAssistantMessage = {
  type: "stream_event";
  event: BetaRawMessageStreamEvent; // From Anthropic SDK
  parent_tool_use_id: string | null;
  uuid: UUID;
  session_id: string;
  ttft_ms?: number;
  user_message_uuid?: string;
  user_message_uuids?: string[];
  resume_reason?: string;
};
```